A translation agency's assistant sends long manuals to a slow terminology checker and keeps chatting with project managers meanwhile. It uses async tools on the Claude Messages API: the app answers a call with a running result (a `tool_result` with `status: "running"`), sends the outcome later as a late result, and declares the wait tool. The team now wants to queue hundreds of these jobs as one bulk submission and to summarize long chats on command.

Neither plan combines with async tools. In batch processing, a request that has the wait tool or `status` ends with an `errored` result, so these jobs stay regular Messages requests. Compaction on demand, the `compaction` parameter, returns a 400 error when `messages` has a running or late result, even after every call has ended. For long chats, compaction at a token threshold (the `compact_20260112` edit) is supported.